Two colleagues run the same script, which redirects Claude's plain answer into a text file. On Noor's laptop the file holds several answers one after another, while on an older build machine it holds only the last one.

The script calls `claude -p`, the non-interactive mode of Claude Code, without `--output-format`, so it gets the default `text` output. When background work that Claude started, such as a background command, leads to additional turns, text output prints each turn's result.

Versions before Claude Code v2.1.295 printed only the last turn's result, so the version on the build machine is the thing to check. On v2.1.295 or later, Noor's team gets every turn's answer in the file, and any script that expects a single answer should allow for several.